**Decision Guide: How Lex Weighed Language Models for a Writing Product**

The writing platform Lex experimented with various large language models before settling on Claude as its primary AI model. Anthropic's case study names three grounds for the choice: tone, cost and quality of output. The questions below restate the considerations that founder Nathan Baschez described. His remarks are his own assessment, and the case study does not say which Claude model version he was describing.

**Does the output sound human?** Baschez found Claude's output more natural and human-like. He said: "Claude is like a sage editor. Its tone and personality give its answers a smarter, more human vibe. It feels less bullet point-y and less robot-generated."

**How does the advice make users feel?** Qualitative improvements in user experience were part of the decision. "We focus on how the advice impacts users emotionally," Baschez said.

**Does the voice fit the brand?** Baschez compared the choice to casting the right actor, and said that Claude's "voice" matched the brand and user experience Lex wanted to create.

**What does it cost compared with the current model?** Baschez called cost "another consideration" and cited a 50% reduction relative to a competitive model Lex had previously used.

**What followed the decision?** The case study reports that, after fully implementing Claude, Lex had the 50% decrease in cost along with a 20-30% reduction in monthly customer churn.